**Q: Am I right that the Claude API has one call for seeing all of an organization's invites and a separate one for looking up a single invite?**

A: Yes, those are two distinct GET endpoints in the organization Invites resource.

```
GET /v1/organizations/invites
GET /v1/organizations/invites/{invite_id}
```

The first is List Invites, which lists the organization's invites. The second is Get Invite, which retrieves one invite by its ID, supplied in the path in place of `{invite_id}`. Choose List Invites when you want an overview of the invites in the organization, and Get Invite when you already hold an invite's ID and want that invite alone.